Ingrid has never worried much about Dependabot's pull requests, because their workflow runs have had little access. She wants Claude to fix the ones that break the build and expects that limited access to carry over.

It changes with who triggers the run. PR Steward attempts fixes on a listed bot's pull requests, and its activity can trigger GitHub Actions workflows:

* **Dependabot triggers the run, or someone re-runs that run**: for most events, GitHub gives it a `GITHUB_TOKEN` that's read-only by default, and Dependabot secrets in place of Actions secrets.
* **PR Steward's push or one of its labels triggers the run**: it gets the same `GITHUB_TOKEN` permissions and Actions secrets as a run that a teammate triggers.

Those workflows can run the updated dependency. Ingrid therefore checks her Actions secrets and `GITHUB_TOKEN` permissions before she lists Dependabot in `.claude/skills/steward/SKILL.md`.